Simpler wording, a revised meaning for the term "Providers", clearer language on software updates, and clearer language on open source software were all introduced together. Anthropic listed these four items as the key changes in a single revision that became effective on April 15, 2024. The document they apply to is Anthropic's Consumer Terms of Service, whose full updated text Anthropic recommended reading alongside the summary.